The file `partials/connectors/storage-examples.md` in Anthropic's Claude for Financial Advisors plugin lists example document stores, the services where a firm may keep its files: Google Drive, Box, Dropbox and Microsoft 365. Its list says which stores exist and never which ones are connected. The file instructs Claude that a store's connection status in the current session is settled only by looking for that store's tools. Claude is therefore told never to report a store as connected, or as not connected, on the grounds that it appears on the list.